A Claude Managed Agents session can span several containers in the self-hosted Docker sandbox of the MongoDB Atlas cookbook, so the agent's files and skills need storage that lasts longer than one container. The sandbox solves this with one Docker volume per session, which backs the directory where the agent works and where skills are downloaded, `/workspace`. The persistence covers that one session only. The volume carries the name `cma-ws-<session_id>` and stays in place until it is removed with `docker volume rm`.